The query plan for the Equity Research Tear Sheet, part of the S&P Global tear-sheet skill in anthropics/financial-services, lists the data requests Claude starts with. Query 1 covers the company profile and market data. Query 2 covers historical financials, and Query 2b covers segments if they are available. Query 3 gathers valuation and consensus, Query 4 the most recent earnings call, and Query 5 stock performance over 1 month, 3 months, 6 months, 1 year and YTD. Query 6 runs only if the user provided comparable companies ("comps") and repeats for each one. Incomplete results are to be broken into narrower follow-ups.